**One block, one author: mixing notices and user input on Claude Sonnet 5.5**

Concatenating an automated reminder onto what a user just typed is a shortcut to avoid. Claude Sonnet 5.5 sometimes suspects genuine mid-task messages of being prompt injection (hostile instructions in content it reads), and keeping the two apart guards against that. The user's words go first, as a text block after the last `tool_result` in the user message. The harness's reminder or other notice follows on its own, in a separate mid-conversation system message.